**`docker compose` outside the Claude Code sandbox: exact config? And does the pattern catch it with no args?**

Put this in `~/.claude/settings.json`:

```json
{
  "sandbox": {
    "excludedCommands": ["docker compose *"]
  }
}
```

With that entry, `docker compose` commands run outside the Bash sandbox and have no sandbox limits. The ending ` *`, a space followed by an asterisk, makes the pattern match whether or not arguments follow, so a bare `docker compose` is covered too. Be aware that Claude can edit a Compose file before running it unsandboxed, and the command can skip the prompt. Some forms can stay sandboxed, such as a command chained after another with `&&`. On Linux and WSL2, the list is ignored while `CLAUDE_CODE_SUBPROCESS_ENV_SCRUB` is `1`.